The organizer of a debating league embeds matches in a web page and wants a sidebar that updates as people arrive and depart and marks who currently has the floor. Her developer needs signals from the call to drive it.

The Embed Meetings guide in the Zoom plugin, part of Anthropic's knowledge-work-plugins repository, listens for such Zoom Meeting SDK events with `client.on()`. `'user-added'` signals that a user joined, and `'user-removed'` that a user left. `'active-speaker'` delivers a payload that includes `userId`, and `'error'` reports SDK errors.

```javascript
client.on('user-added', (payload) => {
  console.log('User joined:', payload);
});

client.on('user-removed', (payload) => {
  console.log('User left:', payload);
});

client.on('active-speaker', (payload) => {
  console.log('Active speaker:', payload.userId);
});

client.on('error', (payload) => {
  console.error('SDK Error:', payload);
});
```

The developer can replace the logging lines with sidebar updates, using `payload.userId` to mark the speaker.